**After running several tools I've been adding one user message per result, and trimming Claude's reply down to its text to keep things tidy. Is that how the Rust example builds history?**

It does neither. The Rust client in the Model Context Protocol (MCP) "Build an MCP client" tutorial (docs version 2026-07-28) appends the assistant's content blocks exactly as they arrived, including the `tool_use` blocks that requested the tools. It follows them with a single user message that holds all the `tool_result` blocks, and then sends the next request:

```rust
messages.push(Message::assistant(content));
messages.push(Message::user(tool_results));

content = self.request_model(&messages).await?;
```

`content` is Claude's latest reply, `tool_results` has one result for each `tool_use`, and `request_model` is the helper that sends the history to Claude and returns the new reply.